# Comparison: the Product Counsel plugin with and without an MCP server

Anthropic's `claude-for-legal` repository on GitHub includes the Product Counsel plugin, whose commands start with `/product-legal:`. How some of its features get their material depends on whether the user's environment has an MCP server (a Model Context Protocol connector to an outside system) for the integration in question, such as document management, launch trackers, eDiscovery, case management or regulatory feeds.

| | MCP server present | No MCP server |
|---|---|---|
| What the relevant features rely on | The server found in the environment | File upload and manual workflows |
| Who brings in the material | The feature, through the server | The user |
| Where configuration is stored | The same `CLAUDE.md` file | The same `CLAUDE.md` file |

To see which column applies to each integration, a user adds the `--check-integrations` flag to the setup command. It shows what is available in that environment:

```
/product-legal:cold-start-interview --check-integrations
```

The last row of the table refers to one fixed path, which holds the plugin's configuration in both cases:

```
~/.claude/plugins/config/claude-for-legal/product-legal/CLAUDE.md
```

The cold-start interview, which is the plugin's first-run setup, writes this file from the interview and from past launch reviews. Updating the plugin leaves the file in place, so setup needs to be run only once. The file can still be changed afterward: the user can re-run setup, edit it directly, or tell a skill to record a new position.